**When `session.status_idle` may not arrive**

`session.status_idle` can't be counted on after a repeated answer to a tool call in self-hosted Claude Managed Agents 0.20.0. An answer is an approval, a denial or a result. If the call it refers to is already closed, the idle event might not follow. Clients that answer tool calls should not wait for the event in that case, and may need changes as part of the upgrade.